# Maintainer's Runbook: Which File of the PDF Skill to Edit

Use this runbook when a change request arrives for an Agent Skill on Claude Platform that is laid out like Anthropic's PDF example.

**The request concerns when the Skill applies.** Edit the `description` in the YAML frontmatter of `pdf/SKILL.md`. Never let it shrink to something vague like `Helps with documents`. An effective version reads:

```yaml
description: Extract text and tables from PDF files, fill forms, merge documents. Use when working with PDF files or when the user mentions PDFs, forms, or document extraction.
```

**The request concerns basic text extraction.** Edit the body of `pdf/SKILL.md`, which loads when the Skill is triggered and holds the overview plus a Python `pypdf` quick start:

```python
from pypdf import PdfReader, PdfWriter

reader = PdfReader("document.pdf")
text = ""
for page in reader.pages:
    text += page.extract_text()
```

Preserve its links: `./reference.md` for advanced features, JavaScript libraries and detailed examples, `./forms.md` for form filling.

**The request concerns forms.** Edit `pdf/forms.md`, not `SKILL.md`. That workflow opens by running `python scripts/check_fillable_fields <file.pdf>` from the file's own directory. If the PDF has fillable fields, the next command is `python scripts/extract_form_field_info.py <input.pdf> <fields.json>`.

**The request concerns API details or usage examples.** In the example's fuller directory layout, these live in `reference.md` and `examples.md`. Both load as needed, as does the form-filling guide, which that layout names `FORMS.md`.

**The request concerns executable code.** Look in `scripts/`, where the fuller layout keeps `fill_form.py` for form filling, `validate.py` for validation, and `analyze_form.py`, a utility script that is run rather than loaded.